`BetaManagedAgentsMemoryStoreBackend` is the type that describes a memory store's backend in the beta Memory Stores API of Claude Managed Agents for Amazon Bedrock. The backend determines where the store's memories are kept. It is set when the store is created and is never changed afterward. Creation uses this request:

```
POST /anthropic/v1/memory_stores
```